Firewall rules for a Claude Enterprise MCP tunnel deployment must allow two kinds of traffic: DNS, and outbound connections on TCP 443 to the required hostnames. A further step applies only to organizations that have an IP allowlist. In that case an Owner adds the egress address of the deployment, or the egress address of its forward proxy, to the allowlist.